**QA filed a bug: a tester opened another page mid-chat, returned, and our Claude support bot had forgotten the conversation. Is that a real defect or just nitpicking?**

QA has a point. The missing behavior is called context retention, which means maintaining the context of a conversation when a user navigates away and returns. It is important for continuity, because it lets the chat carry on from where the customer left it.

Treat context retention as a characteristic of the HTTP service that wraps your Claude chatbot code, the API wrapper you might build with Flask or FastAPI. It sits alongside two other characteristics that service could have: Server-Sent Events (SSE) for real-time streaming, and caching.

If you stream replies, check one related item. Your implementation should save the full response, so a returning user can still view it.